**What does a successful on-demand compaction response look like?**

*My parser looks for a text block with the summary, followed by Claude's next reply. It finds neither. Am I reading the response wrong?*

You're looking for the wrong shape. When on-demand compaction on the Claude API (beta `compact-2026-09-04`) succeeds, the response contains a single signed `compaction` block and no other content. No conversational reply comes with it. The stop reason identifies the case:

```json
"stop_reason": "compaction"
```

Check for that value, then store the block. On the first request after it arrives, you drop the summarized messages from the front of the history and put the block first, for instance as an `assistant` message of its own. Claude's next reply comes from an ordinary request.